Linked billing (beta) never turns a customer-paid Claude API request into a charge for the developer. If Anthropic can't bill the customer, the API refuses the request. The usual causes are a reached spend cap for the app or monthly spend limit for the customer's organization, no credit on the customer's account that can pay, and a connection that has ended. The developer can send the request again as one the developer pays for, unless Anthropic has limited the developer's organization to billing customers.